**We have a tutoring app on the Claude API with hour-long sessions, and our code rewrites earlier turns to tidy them up. A colleague suggested message threads. Good fit?**

The session shape fits, but the rewriting doesn't. Message threads target a long, growing conversation that would otherwise be uploaded again on every call, which describes an hour-long tutoring session. They are a poor fit in three cases: tasks made of a single call, code that rewrites conversation history, and workloads that need context editing or compaction. Your tidying step is the second case, so threads are worth considering only if you drop it. If you do adopt them, keep prompt caching on, since message threads work on top of caching and don't replace it.